**The 30-day requirement: where the data is kept**

The 30-day requirement for Covered Models (Claude Opus 5.6 and the 5, 5.1 and 5.2 versions of Claude Fable and Claude Mythos) leaves retained data in different hands by platform.

| Platform | Retained data |
|---|---|
| Claude API, including Claude Platform on AWS | Handled by Anthropic |
| Amazon Bedrock | Stays in the cloud provider's environment |
| Google Cloud's Agent Platform | Stays in the cloud provider's environment |

Enablement steps for the last two rows come from each platform's own documentation.